**Porting Claude Managed Agents code to Go from cURL or another SDK**

*I've got working cURL requests and a script in another language's SDK. My plan was to convert the JSON keys to CamelCase and call it Go. Any reason that fails?*

It isn't reliable. Go method, namespace, type and field names for Managed Agents can't be extrapolated from cURL request shapes or from another language's SDK. Naming a session's agent by ID shows why, since it goes through a union struct:

```go
Agent: anthropic.BetaSessionNewParamsAgentUnion{OfString: anthropic.String(agent.ID)},
```

Names can also change between releases: the version-specific variant `OfBetaManagedAgentsAgent` is spelled `OfBetaManagedAgentsAgents` in Go SDK 2.16.0 and earlier. For each binding you need, look it up in the Go SDK repository or the relevant documentation page, which are the authority.